On Claude Platform on AWS, rate limits, the maximum number of API requests an organization can make over a defined period of time, are the standard Claude API rate limits. What does not match is the administration around them, as billing and limit management work differently on this platform. One feature is also missing: fast mode is not available on Claude Platform on AWS.